Sanjay built a fresh VM image for running Claude Code sessions. His network test shows every connection blocked, yet it still fails with `FAIL Multipath TCP is on`.

The test is `egress-check.sh`, the egress check script for self-hosted runners behind the self-hosted Agent Proxy, which is in public beta. Sanjay set `NODE=none`, the value for a runner directly on a VM, so the script checks kernel settings instead of node addresses.

The `smc` and `rxrpc` modules must be off: the last line of `modprobe -n -v` output for each must start with `install /bin/false`. Multipath TCP must be off, meaning `/proc/sys/net/mptcp/enabled` is absent or holds 0. Finally, `/etc/request-key.d/dns_resolver.conf` must contain exactly this line:

```text
create dns_resolver * * /bin/false
```

Kernel settings belong in the VM image along with the egress rule, so Sanjay fixes them there and retests.